**Q: Zocks and my CRM both hold information on a client. I'd guess the pre-meeting skill treats the CRM as the authority without asking me. Is that so?**

That's right. The `pre-meeting` skill in Anthropic's Claude for Financial Advisors plugin normally asks the advisor which of two overlapping systems is the book of record, but two routes are defined in advance instead. First, the CRM's household record is the book of record, and the meeting-intelligence tool, such as Zocks, only colors it. Second, the held-away alts check reads an alts platform only when the prep document doesn't already read that platform's holdings. Neither route prompts a book-of-record question to the advisor.